**A developer vanished from the report after changing her login**

*One teammate switched her Claude Code sign-in to our claude.ai Team seat on Monday. Since then the Claude Code Analytics API shows nothing for her. Is this a bug?*

It is expected behavior. Signing in to Claude Code with a Claude subscription plan, such as Pro, Max, Team, or Enterprise, attributes the activity to the person's claude.ai organization. The Claude Code Analytics API returns only usage authenticated against your Claude Console organization, so her sessions under the Team login are left out of its responses. To see them, use the Analytics dashboard in claude.ai (Team and Enterprise plans) or OpenTelemetry export (any plan). Claude Enterprise organizations can also use the Claude Enterprise Analytics API.